**Q: I'm mapping the unpause response into a struct. What top-level keys should I expect on a Managed Agents deployment?**

The beta Unpause Deployment endpoint of the Claude API returns a `BetaManagedAgentsDeployment` object. Anthropic's sample 200 response has these top-level keys:

- Identity: `id` (like `depl_...`), `type`, `name`, `description`, `metadata`
- What it runs with: `agent`, `environment_id` (like `env_...`), `vault_ids` (entries like `vlt_...`), `resources`, `initial_events`, `async_tools`
- Timing and spend: `schedule`, `budget`
- State: `status`, `paused_reason`
- Timestamps: `created_at`, `updated_at`, `archived_at`

That grouping is only for readability, since all of them sit at the same level. In the sample, `archived_at` and `paused_reason` are `null`, `metadata` is an empty object and `resources` is an empty array. The list reflects one example response.